**I wanted to lock a repo down in our Claude Tag Bundle, so I added it to `read_only_repositories`. I assumed that would override write access, but I got a 400. What happened?**

That list doesn't override write access when sent alone. The Claude Tag API, a beta for Claude Enterprise organizations, answers with `repository_writable` and status `400` when a request holds only `read_only_repositories` and an added entry names a repository that the Bundle can already write to.

Making the repository read-only takes both lists in one request, so include `repositories`, the write access list, as well. If write access should stay, drop the entries reported in `error.details.repositories`. The read-only field is `readOnlyRepositories` in the Java and PHP SDKs and `ReadOnlyRepositories` in C# and Go.